The `amount` inside `usage.list_cost` on a Claude Managed Agents (beta) session is a string that holds a whole number of cents. It sits beside a `currency` code:

```json
"list_cost": {
  "amount": "187",
  "currency": "USD"
}
```

Here "187" means $1.87, not $187. The figure is cumulative: it covers everything the session has consumed so far, priced at public list rates. Because the value arrives as a string, parse it to an integer before doing arithmetic with it.